**Can I create a WIF federation rule through the Claude Admin API now and decide on workspaces later?**

Not entirely, because the create request must say something about workspaces. A Workload Identity Federation (WIF) rule binds an identity provider's issuer to a service account, and creating one requires one of two fields:

- `workspace_id`, which enables the rule in that workspace as soon as it is created.
- `applies_to_all_workspaces: true`, the alternative to naming a single workspace.

If you know only one workspace today, pass its ID (for example `wrkspc_01JwQvzr7rXLA5AGx3HKfFUJ`) as `workspace_id`. You can enable the rule in further workspaces afterward through the `/federation_rules/{rule_id}/workspaces` subresource under `/v1/organizations`.